**Somebody left a huge debug log in our plugin folder. It zips down to almost nothing, so why would the upload be refused?**

That extreme compression is the cause. In the Claude Enterprise Plugins API, the content scan refuses a version whose files together unpack to more than 50 times the size of the archive that Anthropic stores for it. Anthropic can change this ratio.

While content scanning is on, uploading such files returns `400`, and the `message` says that the files are too repetitive. Logs and data files are the frequent culprits. Remove the log or shorten it, then upload again.